**Decision guide: which log signals from a scheduled reviewer need action**

The Claude Cookbook's scheduled repository reviewer (Claude Agent SDK for Python) runs a baseline review, then follow-ups that resume the earlier session. Use these cases to decide what to change.

**The summary shows a few denials and `subtype=success`.** Change nothing. A `PreToolUse` hook, which checks tool calls before they execute, confines reads to the repository. It refuses root-anchored Read attempts such as `/app/config.py`, and the agent tries again with in-repository paths. Some runs show no denials, depending on what the agent tries first.

**Denials come from Glob patterns like `**/*.{py,md}`.** The hook rejects brace expansion too, and each rejection spends retries from the turn budget. If your reviews depend on such patterns, adapt the hook to expand them and check each expansion the same way.

**A follow-up overlooks a file added since the last run.** Inspect the prompt. The follow-up sets `resume` to the first run's `session_id` and uses the follow-up schema, so the earlier reads are already loaded. Unless the prompt opens by asking for a new file listing, the agent can answer from those reads alone. The recipe's wording is "List the repository's files again, then read the source files as they stand now."

**`RESUME-LINK-BROKEN` appears on its own line.** One of three continuity checks in the `RESUME-LINK` line failed. Read `same_session` to see whether both runs share a session, `prior_review_id_echoed` to see whether the follow-up named the first review's id, and `recalled_findings` to see how many first-run finding ids came back.

**All three `RESUME-LINK` fields hold.** The reviewer answered from the review it performed earlier, and no change is needed.